Does fanning work out to many agents loosen the rules on a tool? In Claude Managed Agents (beta) it doesn't: a tool used inside a dynamic workflow run by an agent that the workflow defined still has its permission policy. That agent's equipment comes from the session agent, namely its skills, its `mcp_servers` and its `tools`. Everything in those three groups is handed over today, but that is current behavior and not an API guarantee, so a design shouldn't count on a workflow-defined agent always getting the complete set.